**One call is typical, but a long turn may be paused**

Send a question, receive a complete answer: that is the usual pattern when Claude searches the web through the Messages API, because all the searches normally happen inside the one request. A turn that runs long may not follow this pattern, since the API is able to pause it before Claude has finished. Code that uses the `web_search` tool can recognize the situation by checking the response's `stop_reason` field, whose value for a paused turn is `pause_turn`.